**Two similar strings in an old config**

*I found `code-execution-2025-05-22` and `code_execution_20250522` in a config file. Typo, or two separate things?*

They are two separate settings from the same legacy setup. The underscored `code_execution_20250522` is a tool type: the legacy version of Claude's code execution tool, which could run Python only. The hyphenated `code-execution-2025-05-22` is the beta header that went with it. Current tool types, meaning `code_execution_20250825` or later, require no beta header, and they support Bash commands and file operations. If you replace the tool type, check any code that parses responses, because `code_execution_result` blocks give way to `bash_code_execution_result` and `text_editor_code_execution_*_result` blocks.